**Q: After subtracting the prompt's own mentions, our "rerun the test suite after each edit" rule shows 1 hit across dozens of Claude API transcripts. How much will deleting it save?**

Essentially nothing. What you ran is an engagement census, a count of the artifacts an instruction demands, corrected for the marker's appearances in the prompt. A corrected count near zero means the model is ignoring that instruction in your app. An ignored rule triggers no suite runs, so there is no spending to remove.

The text is dead weight, and while it is cached it is nearly free to carry. Deleting it will not cut cost. Savings come from instructions that do trigger redundant actions, so turn to the rules whose corrected counts are high and ask whether the work they cause is needed.